The numbers do not match at a company that makes smart-thermostat firmware. Engineers describe several Claude jobs that work on code in the cloud on a timer, yet the developer's transcript export contains only a few of those runs. He suspects a bug in his script.

The gap is a known limit of the Compliance API, whose session endpoints serve Claude Enterprise organizations only. His export uses the remote session list. That list returns cloud runs of Cowork scheduled tasks, but it omits most runs of Claude Code cloud scheduled tasks, which is what the engineers created. The few runs that he does see fit the exception: the list can return a run that belongs to a project in the new projects experience.

He labels the export as partial for Claude Code cloud scheduled tasks. The Compliance API cannot give him a task count to compare against, since no endpoint lists scheduled tasks.